**Design note: review before or review after in the desktop app's Code tab**

The Code tab of the Claude desktop app gives Claude Code a graphical interface built around two activities: asking Claude to work on code in a folder on your computer, and reviewing the changes yourself, all without a terminal. The timing of that review depends on the *permission mode*, which is displayed in the row under the prompt box and tells you whether Claude waits for your approval.

**Review after the edit: Auto and Accept edits.** Under either of these modes Claude applies its file changes itself. An indicator such as `+12 -1` then appears, and the changes can be examined in the diff view. By the time you read the diff, the files have already been modified.

**Review before the edit: Manual.** Here Claude proposes each change and holds it until you approve. The interface supplies three things: a diff of exactly what will change, buttons to approve or decline each change, and real-time updates while Claude works through the request.

| Mode | Does Claude wait before editing a file? | What you review |
| --- | --- | --- |
| Auto | No | Applied changes, in the diff view |
| Accept edits | No | Applied changes, in the diff view |
| Manual | Yes | Each proposed change, as a diff |

The practical consequence is to glance at the permission mode before sending a task. Someone who expects approval buttons while the row shows Auto or Accept edits will find the edits already made and the `+12 -1` style indicator showing.